A developer defines `send_to_user`, a tool that displays its input to the user word for word, and then finds that Claude Fable 5 hardly ever calls it. That outcome is expected when the system prompt is silent about the tool. The prompt should tell the model to call it between tool calls whenever there is content the user must read verbatim. It should also keep narration and internal reasoning out, because heavy use for non-user-facing text undermines the tool. Instructions of this kind are called elicitation language.